Users rejected 39% of the plans Claude put to them for approval but only 3% of individual permission requests, according to figures Anthropic published in August 2026. Anthropic read the resulting 97% approval rate as a sign that many people click through by reflex instead of reviewing every command, while granting that most of these requests are probably for safe, routine commands. Both rates describe how people respond to dialogues in Claude Code.